**I'm new to Claude Code. A shell command came back with "task output swap refused". What got swapped?**

The message concerns the file in which Claude Code stores a command's output. For every Bash command, Claude Code writes the output to a file inside its temp directory. Whenever it opens one of those files, it first verifies that the path still leads to the file it created, and that no symbolic link, additional hard link, or relocated directory is sending the path elsewhere.

A Bash tool result starting `task output swap refused`, followed by a reason in parentheses and the file's path, tells you that this verification failed. Claude Code declined to read or write output through that path. Versions before v2.1.260 sometimes displayed the message even though no link or moved directory existed.